Tomás maintains a nightly provisioning job for a game studio. One step switches on a workload identity federation rule for each workspace, and the job sometimes reruns after a network timeout. To avoid trouble, he keeps a text file of rule and workspace pairs already handled and skips them.

That bookkeeping file is not needed for this step. The Claude API's Add Federation Rule Workspace endpoint, `POST /v1/organizations/federation_rules/{federation_rule_id}/workspaces` in the beta organization API, is idempotent, meaning that repeating the request is safe. If the rule is already enabled for the workspace, the call returns the existing enablement. Tomás can send the request on every run with his `org:admin` OAuth access token. One exception to plan for is a rule that has been archived, which the endpoint rejects with HTTP 400.